`stop_reason` separates a natural finish from two imposed stops in a Claude API response. The value `end_turn` means Claude completed its response on its own. The value `stop_sequence` means generation hit a custom stop sequence. The value `max_tokens` means it hit the request's `max_tokens` limit, and the remedy is to increase that limit or use streaming. In TypeScript:

```typescript
if (response.stop_reason === "max_tokens") {
  console.log("Token limit reached: raise max_tokens or use streaming");
}
```